**Q: I'm new to marketing and people keep saying "voice" and "tone" as if they're interchangeable. Does the brand-review skill in Anthropic's Marketing plugin treat them as one thing?**

It separates them. In the brand-review skill (`/brand-review`), the brand voice stays consistent, while tone adapts to context. Tone is defined as "the emotional inflection applied to the voice."

In practice, one brand keeps the same voice everywhere and shifts its tone by channel and by situation. The skill's guidance gives a press release a formal, factual, newsworthy tone and an error message an empathetic, helpful, blame-free one, yet both would be written in the same underlying brand voice.